"Both buttons take me straight to our permission screen," writes the developer of a beekeeping-records app. She is trying the dialog box that Claude shows when someone adds her connector, and **Continue with Claude** and **Use a different login** give identical results.

With sign-up from your connector (part of the signing in with Claude beta), the causes are checked in a fixed order. The first is the browser itself. If it is logged in to her product, her server might skip to its permission screen for both options, so she logs out and tries again.

If that changes nothing, she checks whether her authorization URL already has its own `idp_hint` value, in which case Claude doesn't add `idp_hint=claude`. The last check is her own code that handles `idp_hint`, because the server might not be reading the parameter.